A Claude Managed Agents session that has paused because of spending can be continued by increasing its session budget, the platform-enforced dollar limit on one session's list cost. The pause arrives once metered cost reaches that limit, and it may land a fraction beyond it. A developer can recognize this situation by the stop reason that the session carries, which reads `stop_reason: budget_reached`.